**Asking for more documentation on a pended request**

Exact documents, exact dates and the particular details needed are what Claude is told to name when a prior authorization request is pended, that is, neither approved nor denied but left pending until further documentation arrives. Spelling these out is what makes the request actionable. "Actionable pend requests" is the label for this hint in the implementation notes of Decision & Notification, which is Subskill 2 of the Prior Authorization Review skill for payer organizations in Anthropic's anthropics/healthcare repository on GitHub.